`$message->content` holds the content blocks of a Claude response in the Anthropic PHP SDK, with `$message` being the result of `$client->messages->create`. A `foreach` loop goes over the blocks, an `instanceof TextBlock` check picks out the text ones, and `$block->text` gives the words to echo. The class is imported as `Anthropic\Messages\TextBlock`.

```php
use Anthropic\Messages\TextBlock;

foreach ($message->content as $block) {
    if ($block instanceof TextBlock) {
        echo $block->text . PHP_EOL;
    }
}
```